A session listed beneath another one in the Claude Desktop Code tab sidebar can be a task that Claude started separately and that reports back to the original session. In a third-party (3P) deployment, every such session makes its own requests to the organization's inference provider. These are nested sessions, which v3.1623.0 (2026-10-20) added to local and SSH sessions in third-party deployments.